**Q: When something worrying turns up in diligence, what does the dd-checklist skill have Claude write down about it?**

The skill calls such findings red flags and tells Claude to maintain a running list of them as they are discovered during diligence. For each one, `dd-checklist` (part of the private-equity plugin in Anthropic's anthropics/financial-services repository) asks for five pieces of information:

- what was found
- which workstream it belongs to
- its severity, rated deal-breaker, significant or manageable
- the mitigant or path to resolution
- the impact on valuation or deal terms

This red flag summary is the fourth step of the skill's workflow, and red flags also appear on the summary dashboard in its output.